Yuki is a product analyst who needs to know which columns the company stores for each customer account. Her company uses PlanetScale, and a colleague has installed an add-on in her Claude Code setup, but she has no idea what to type or whether there is a command syntax to learn.

The add-on is the PlanetScale plugin from the Claude marketplace. Once it is installed, Claude accesses PlanetScale resources through natural language, so an ordinary sentence is enough. The plugin's listing offers these example prompts for data access:

- "List all databases in my PlanetScale organization"
- "Show the schema for the users table on the main branch"
- "Find the slowest queries hitting my production database"

The second prompt fits Yuki's question. A schema is the structure of a table, and the prompt names both the table and the branch that she wants Claude to look at.